# A conversation during onboarding: what the agent sees of its memory

*Two engineers discuss Claude Managed Agents (beta) sessions running in a self-hosted sandbox.*

**Ines:** Does the agent need special tools to reach a memory store?

**Tomas:** No. Our worker downloads each store into its `mount_path` below `/mnt/memory/`, the same place cloud sessions use, and the system prompt tells the agent about it. A store named "User Preferences" appears at `/mnt/memory/user-preferences/`. The usual file tools work there. The worker syncs after tool calls, does a final sync and deletes the directories it made.

**Ines:** So a successful `edit` means the memory is saved?

**Tomas:** Saved on local disk only. `write` and `edit` change the sandbox copy until an upload happens. Kill the worker before that and the edit is gone, and since no teardown runs, the directories are left behind.

**Ines:** Could a script keep temporary files in `/mnt/memory/`, beside the stores?

**Tomas:** It isn't scratch space. The file tools refuse writes outside the store directories, and anything a shell command puts there is never synced.

**Ines:** And the hidden `.anthropic-memory-store` file?

**Tomas:** That marker ties the directory to its store, so leave it alone. If it's missing or modified while files remain, the worker doesn't sync the directory and won't remove it at the end.

**Ines:** How do I see what the agent did?

**Tomas:** Memory reads and writes appear in the session's event stream as ordinary tool events. Memory versions, redaction, and viewing or editing in the Claude Console behave as they do for cloud sessions.